A Claude Managed Agents (beta) self-hosted worker that wraps a Model Context Protocol (MCP) server registers two groups of tools together: the built-in agent toolset, and the server's tools converted to a runnable form. Each SDK that has the worker provides one function for each group:

| SDK | Built-in toolset | MCP conversion |
| --- | --- | --- |
| Go | `agenttoolset.BetaAgentToolset20260401()` | `mcp.NewBetaTools()` |
| TypeScript | `betaAgentToolset20260401()` | `mcpTools()` |
| Python | `beta_agent_toolset_20260401()` | `async_mcp_tool()` |